"Claude Refund Request" is the support messenger option for refunding a paid Claude plan payment that the Terms of Service define as refundable. To use it:

1. Log in and click your initials or name in the lower left corner.
2. Select "Help," then "Get help."
3. Open the messenger on the right side of the window.
4. Click "Send us a message."
5. Click "Accept," then "Claude Refund Request."
6. Select a refund reason.
7. Follow the prompts to check eligibility.
8. If eligible, continue in the messenger to cancel and refund the plan.